**Q: I've evaluated a lot of coding models, and most can handle a single task. What did Optiver say was different about Claude?**

Consistency across a long chain of steps. In Anthropic's case study, Lance Braunstein, CTO of the trading firm Optiver, said: "Plenty of models can do any individual step in this pipeline. Far fewer will do fifteen steps in sequence and still be right at the end, and that's what long-horizon engineering work demands."

Optiver also values output that flags uncertainty over output that offers a plausible guess. The reason comes from exchange connectivity, the software linking Optiver's systems to an exchange: a mistake that slips through review there reaches the market.